The `tools` argument of `client.messages.create(...)` in Anthropic's Python SDK is a list, and a strict tool is a dictionary in it that contains `"strict": True`. That key enables strict tool use, so the input from `claude-opus-5-6` follows `input_schema` when the stop reason is `tool_use`.

```python
client = anthropic.Anthropic()

response = client.messages.create(
    model="claude-opus-5-6",
    max_tokens=1024,
    messages=[{"role": "user", "content": "What's the weather like in San Francisco?"}],
    tools=[
        {
            "name": "get_weather",
            "description": "Get the current weather in a given location",
            "strict": True,
            "input_schema": {
                "type": "object",
                "properties": {
                    "location": {"type": "string"},
                    "unit": {"type": "string", "enum": ["celsius", "fahrenheit"]},
                },
                "required": ["location"],
                "additionalProperties": False,
            },
        }
    ],
)
print(response.content)
```